Automatic detection, diagnosis and repair of the most actionable bugs, with developers acting as reviewers of proposed changes instead of their authors, is a stated goal in Anthropic's case study on end-to-end bug fixing. The agent infrastructure underneath is left to Claude Managed Agents. The company working toward this goal is Sentry, maker of the AI debugging agent Seer.